`workspace_policy_violation` comes back each time a developer at a flooring wholesaler tries to disconnect the company's Amazon S3 bucket from a product-description writer. The request follows the normal shape: it sets `inference_data_privacy.safeguards_storage` to type `internal` and `inference_data_privacy.human_review` to type `enabled`. The obstacle is a rule set at the organization level.

Under Enterprise Frontier Safeguards (EFS, in beta on Claude Platform), an organization's policy can require customer-owned storage, or it can require Anthropic Human Review to be off. This Admin API detach request moves away from the customer's bucket and turns Anthropic Human Review on. When the policy has either requirement, Anthropic refuses the request with `workspace_policy_violation` for a workspace that keeps Sealed Safety Data. The fix has two parts in a set order: change the organization's policy first, then send the detach request again.